A partner at a boutique advisory firm is skeptical of AI-made slides, and before a trial he wants to hear from a firm that has tested them. One such account comes from Bain & Company, quoted in Anthropic's December 16, 2026 post "Advancing Claude for Microsoft 365."

Abhirath Sharma, Manager, TSG Product Management at Bain & Company, spoke about Claude for PowerPoint, Anthropic's add-in for Microsoft PowerPoint. He said: "In internal evals, the improvement of Claude for PowerPoint has been clear, with gains in visual craft as well as basic formatting." Evals are evaluations, in this case Bain's internal ones. Sharma added a second kind of evidence: "Our consultants see it too, reporting a notable improvement in understanding layout and slides that are closer to production-ready." His wording was "closer to" production-ready, and both findings are Bain's own.